`Cross-matter context:` is a flag in the practice-level CLAUDE.md of the corporate-legal plugin from Anthropic's claude-for-legal repository. Its default value is `off`. In that state, the matter-workspace skill instructs that a skill working in matter A never reads files in `matters/B/` for any other `B`, where each folder under `matters/` holds one client's or engagement's workspace. The skill describes this rule as "the confidentiality guarantee the setting exists to provide."